# Pre-launch checklist: offering EFS on Amazon Bedrock and one more platform

Use this list when a product will serve Enterprise Frontier Safeguards (EFS) customer traffic on Amazon Bedrock (bedrock-runtime) and at least one other platform. EFS lets eligible customers of your product use supported Claude models, with their safety data in a bucket that you or they hold.

1. **Confirm approval.** Your company needs Anthropic's approval to offer EFS.

2. **Record the release stage.** Every supported platform marks the feature as beta. Changing platforms doesn't change that status.

3. **Check the API.** Plan the traffic around the Messages API, since each platform lists that API alone for EFS customer traffic.

4. **Check the Bedrock model.** It has to be Claude Fable 5.2, Claude Fable 5.1 or Claude Fable 5. Those three are the full extent of support on bedrock-runtime.

5. **Start in the right place.** On Bedrock, the entry point is the setup steps for Amazon Bedrock, which also cover applying.

6. **See whether the same model works on the second platform.** All three Fable versions are also named for the Claude API, Claude Models on Google Cloud (Anthropic managed) and Claude Models on Google Cloud (Google managed). No other family is named on all four platforms that list models individually.

A team that picks Claude Fable 5.2 on Bedrock, for example, can keep that model when it adds the Google managed offering. A team that started with Claude Sonnet 5.6 on the Claude API fails item 4 and needs a Fable model for its Bedrock traffic.